The `content` field of a `compaction` block holds the summary that threshold compaction (beta) writes on the Claude API, and it needs a check before you create a message thread from the block. If it is `null`, the API ignores the block, returns no error, and the new thread contains none of the conversation. A request that carries the `compact-2026-09-04` beta header gets a 400 error instead. In Python, with `block` as the `compaction` block from the response:

```python
has_summary = block.content is not None
```